**I assumed `GET /v1/files/{file_id}` on the Claude API hands me the file's bytes. What does it actually return?**

That request is the Get File Metadata endpoint, from the beta files part of the Claude API reference, and what it returns is a `BetaFileMetadata` object. The object is a description of the file rather than its contents. In the reference's example of a successful (200) response, it is JSON that includes the file's `id`, `filename`, `mime_type` and `size_bytes`, along with timestamps, a `downloadable` flag and a `scope` object. If you are naming a type for the response in your own client, `BetaFileMetadata` is the name the Claude API reference uses.